Work that comes up again and again in Claude Cowork benefits from having its folders, its instructions, and its memory held in one place. The feature that bundles those three things for recurring work is the project. Someone on the legacy Cowork setup, with **Chat** and **Cowork** shown as two options in the message box, will find their projects listed in the **Project** picker on claude.ai.